What does a team gain and risk by replacing an interactive Claude API tool loop with one pre-filled batch request? A published measurement points to a cost near half that of the interactive setup. The risks were a pass rate that held less firmly and prompt-cache hits that are only best-effort when batch requests run concurrently. These results show direction and rough size, and other workloads may differ. They come from the worked example in the Anthropic cookbook, where a tool loop was flattened into a single batchable request.